**Q: Minimal Python switchboard for Claude's browser tool calls, please.**

For the browser use tool (`browser_toolset_20260801`), branch on the member name, pull that member's parameter out of the input, and raise an error for anything else. The handlers (`navigate`, `click` and the rest) are your own browser automation functions.

```python
def handle_browser_action(name, tool_input):
    if name == "navigate":
        return navigate(tool_input["url"])
    elif name == "read_page":
        return read_page()
    elif name == "left_click":
        return click(tool_input["target"])
    elif name == "type":
        return type_text(tool_input["text"])
    elif name == "screenshot":
        return capture_screenshot()
    raise ValueError(f"Unknown or unimplemented member: {name}")
```

The `ValueError` isn't meant to crash your app. The loop that walks the turn's calls wraps this function in `try`/`except`, puts the message in the result's `content`, and sets `is_error` to `True`. Call the dispatcher only for blocks whose `toolset_name` is `"browser"`.